**Q: Hand-testing prompt variations for speed is eating my week. Can something try phrasings for my Claude API app and check that answers stay good?**

Run `/claude-api hillclimb` with the goal "Cut latency". It tries different prompt wordings against your project's eval, so each candidate is tested on your own tasks.

Two conditions decide whether it fits. First, the model and the effort level should already be settled, with prompt wording as the remaining work. Second, the eval has to be runnable, because that's what the wordings are tried against. If you don't have one, deal with that first: `/claude-api build-eval` is the subcommand for building it. Before starting, look at where wording can shorten the wait in your code and where it can't, since it doesn't help everywhere.